`find_standards_progression_from_standard` is the call that Anthropic's `k12-lesson-differentiation` skill makes to the Learning Commons Knowledge Graph when it looks for the prerequisite of a math standard. Claude calls it with the teacher's standard code. If the Knowledge Graph returns a predecessor standard for the teacher's framework, Claude is to use that standard verbatim. The skill's math reference names this the preferred path regardless of whether the framework is CCSS (Common Core), TEKS (used in Texas) or another state system.